"Retired" is a label in the price table of Claude's Message Batches API, and it marks four models: Claude Opus 4.1, Claude Opus 4, Claude Sonnet 4.5 and Claude Sonnet 4. A model with this label may still be available on other cloud platforms. The exceptions listed are Claude Models on Google Cloud (Google managed) for Opus 4.1, Opus 4 and Sonnet 4, Bedrock as well for Opus 4.1, and Amazon Bedrock (bedrock-runtime) for Sonnet 4.5.